**My conversation got compacted while one of my async tools was still working. I've been using a message thread in the Claude Messages API. Should I carry on with it?**

No. If an async tool call is still running at a `compaction` block, send the conversation without `thread`.

Compaction at a token threshold (the `compact_20260112` edit) is supported with async tools, but this case changes what you keep. Normally you can drop the messages before a `compaction` block. When a call was still running at the block, keep those messages so that the call can still accept results, and keep them even after the call ends. A thread that starts at a `compaction` block is also a case where a late result should be expected to return `thread_not_found`.